`Stream` objects in the Anthropic Ruby SDK (anthropic-sdk-ruby) gained `for item in stream` style iteration in version 0.1.0-alpha.1, released on 2025-04-08. The release notes placed this addition among the breaking changes.

```ruby
for item in stream
  # work with each item
end
```

The same alpha release fixed Ruby's built-in `to_enum` and `enum_for` methods, which produce enumerators, for the SDK's pagination classes.